**Catching new messages in old cloud sessions**

Sessions created weeks ago can gain new transcript activity, and the default newest-created-first order of `GET /v1/compliance/apps/sessions/remote` doesn't highlight them. Claude Enterprise integrations handle this in two steps: one complete default-order listing, followed by polls for whatever was active since a chosen time. Poll results begin with the least recently active session and may include a few whose last activity came shortly before your cutoff. In the Claude Compliance API, request this with `order_by=updated_at` and `updated_at.gte` (or `updated_at.gt`), for example `updated_at.gte=2026-12-03T08:00:00Z` with `limit=500`.